A podcast producer with a trained ear is testing a voice assistant and notices an occasional tiny click, often just as a reply begins or ends. He wonders what causes it.

The ElevenLabs <> Claude cookbook in Anthropic's claude-cookbooks repository explains that its script, `stream_voice_assistant_websocket.py`, may occasionally produce brief pops, clicks or audio dropouts. The script uses MP3 audio, which is required for the ElevenLabs free tier. When MP3 data is streamed in real-time chunks, FFmpeg occasionally receives incomplete frames that cannot be decoded. The cookbook lists three moments when this typically happens: at the start of streaming, when the first chunk may be too small; during brief network delays; and at the end of audio generation, when the final chunk may be partial. The first and third match what the producer hears.